Claude Science (beta) in Claude offers two collaboration features on Team and Enterprise plans. A member can share a new analysis, or a project moved from the standalone app, so teammates can explore the results and pick up where that member left off. A member can also build a pipeline once and bundle it as a plugin that teammates run on their own data. An admin may need to turn these on, and they may not be available to every organization.